# Troubleshooting: no answer yet from Anthropic support

**Symptom.** You messaged Anthropic support about Claude, the Claude API or the Console. Fin, the AI support bot, passed your request to the human Product Support team, and no specialist has replied.

**Why this happens.** Anthropic support is asynchronous rather than live. Once a request reaches the team, a specialist investigates it and responds in the conversation where it began. Response times are not uniform; they vary by plan and by the severity of the issue. Handoff to a specialist applies to users whose accounts include human support.

**What to avoid.** Do not file a new request about the same problem. A second request is a duplicate that has to be triaged again, and this usually delays the answer. Keep one conversation per issue.

**What to do.** Write a reply in the conversation you already have, either in the support messenger or by email. Replying moves the conversation back into the queue, and its history stays intact.

**If you hoped to call.** Anthropic has no phone or video support. Written messages through the messenger and email are the support channel. Enterprise customers can ask their Anthropic account team to arrange a live working session.

**If the problem is a business-critical outage.** Organization owners and admins on qualifying Claude Enterprise plans have prioritized options in the support messenger. These options are limited to those roles and to Enterprise plans that qualify. For everyone, the current platform status is always available on Anthropic's status page.